**The `aud_tenant` claim**

`aud_tenant` is a claim in the identity assertion, the signed JWT used by Enterprise Managed Auth for Claude connectors on Team and Enterprise plans. Its value is the connector developer's own ID for the customer's workspace, meaning that customer's tenant in the developer's product. It exists for cases where `iss` by itself doesn't identify a workspace. For Claude-issued assertions, administrators type the value into Claude; otherwise they enter it in their identity provider, provided it has the field. Because Claude never checks what was entered, the authorization server should use `aud_tenant` for choosing the workspace and nothing else.